Setting `include_archived=true` changes what a list request returns in Claude Managed Agents (beta): archived vaults and archived credentials appear in the results. Without it, the default applies and they are excluded. Archiving purges secrets but retains records for auditing, so any audit that needs to see those retained records through a list call has to pass the parameter.

```
include_archived=true
```